**Option B, "Negotiate," in the ip-legal cease-desist skill**

"Negotiate" is option B for handling an incoming cease-and-desist letter in the cease-desist skill of Anthropic's ip-legal plugin. It fits when a middle-ground business deal, such as a license, coexistence or a rebranding timeline, resolves the matter. The next step is a holding letter and the opening of a negotiation track. The skill names two tradeoffs: it commits time, and it requires care on settlement-communication posture, since protection under FRE 408 or a state equivalent "attaches from substance and context, not labeling alone."